Supporting models deserve an audit when the main model becomes Claude Opus 5.6. If your Messages API code ran on Claude Sonnet 5.6 or 5.5 and lists a Sonnet model as its fallback or advisor, that entry has to change. If it ran on Claude Sonnet 5 or on Claude Opus 4.6, 4.7, or 4.8, be ready for advice that arrives encrypted, and name a supported advisor in the advisor tool.